**User rephrased after a stopped response and got refused again. Why?**

We showed "try rephrasing," they did, and the new wording looked harmless. Same Claude model, and we send the whole conversation each time.

**Answer:** Check whether the original message is still in your `messages` list. When a safety classifier stops a streamed Claude response, the turn that it declined keeps affecting the conversation: for as long as that turn remains in the history, later requests to the same model continue to be refused. Appending a reworded message after it doesn't clear the problem. Once a Messages API stream ends with `stop_reason` `"refusal"`, take the declined turn out of the history, and only then add the user's next message and send the request.